The NDA triage closing action is a setting gathered by the cold-start interview in Anthropic's commercial-legal plugin. Claude asks what someone should do with the output once they finish triaging an NDA (nondisclosure agreement). The examples offered are emailing the output and the NDA to a team inbox, submitting to the NDA workflow in the CLM (contract lifecycle management system), and forwarding to a contracts manager. The answer becomes a standing instruction appended to every NDA review.